Hotel front desk staff tap a button to get a one-sentence reply to a guest's message, and the Go service behind it wants Claude to answer with no reasoning step. The Anthropic Go SDK turns thinking off through the `Thinking` field of `anthropic.MessageNewParams`:

```go
Thinking: anthropic.ThinkingConfigParamUnion{OfDisabled: &anthropic.ThinkingConfigDisabledParam{}},
```

Whether the Claude API accepts this depends on the model and on effort, the cost-quality setting found at `Effort` under `OutputConfig`. Claude Opus 5 accepts it only at effort `high` or lower. Pairing it with `xhigh` or `max` returns a 400 error. Opus 5 defaults to `high`, which falls inside the accepted range.

Claude Opus 5.6, Claude Sonnet 5.6 and Claude Opus 5.5 return a 400 for `OfDisabled` at every effort, because thinking is always on there. If the hotel's service runs on one of those three, it removes the line and lowers `Effort`.